A potter who teaches glazing workshops sends a weekly newsletter to her students and wants to handle it from the same Claude conversation where she already plans her lessons. Her list lives in Kit, an email marketing service for creators.

Kit has a listing in the Claude marketplace, the Kit MCP, which she can add with the "Add to Claude" button on that page. According to the listing, it lets her analyze newsletter performance, draft and schedule emails, manage subscribers and tags, and build sequences. She can ask how last week's issue performed, have a draft of the next one written and scheduled, and keep her subscriber tags in order, all from Claude.